The `openshell-policy` quickstart, at `managed-agents/self-hosted-sandboxes/openshell-policy` in the anthropics/claude-quickstarts repository, is a reference for governing network access when several kinds of Claude Managed Agents run their tools in NVIDIA OpenShell sandboxes. It builds on the neighbouring `../openshell/` quickstart, which hands one `policy.yaml` to every session. Three pieces are added on top: a signed ceiling on each kind of agent's access, a proof that each sandbox's policy stays inside that ceiling, and a record of what was proved and decided.